**`cma-sandboxes` network policies and node ports**

The network policies in `cma-sandboxes`, Anthropic's Helm chart for running a Claude Managed Agents (beta) sandbox per session on Kubernetes, have a gap that applies to every cluster. They don't cover the ports on which the cluster's own nodes listen. This holds on Google Kubernetes Engine, on Amazon EKS, and elsewhere. Node isolation is yours to handle, and the chart's install guide in the `anthropics/anthropic-cli` GitHub repository treats it under the heading "Node isolation you own."